**We use Claude Platform on AWS. Can I list models with the same bearer-key curl command that hits api.anthropic.com?**

The AWS request looks different. On Claude Platform on AWS, models are listed at the regional URL `https://aws-external-anthropic.$AWS_REGION.api.aws/v1/models`, and the request is signed with AWS SigV4 using your AWS credentials:

```bash
curl https://aws-external-anthropic.$AWS_REGION.api.aws/v1/models \
    -H 'anthropic-version: 2026-10-21' \
    --aws-sigv4 "aws:amz:$AWS_REGION:aws-external-anthropic" \
    --user "$AWS_ACCESS_KEY_ID:$AWS_SECRET_ACCESS_KEY" \
    -H "x-amz-security-token: $AWS_SESSION_TOKEN" \
    -H "anthropic-workspace-id: $ANTHROPIC_AWS_WORKSPACE_ID"
```

The region appears twice, in the hostname and in the `--aws-sigv4` value. The access key pair goes in `--user`, the session token in `x-amz-security-token`, and the workspace ID in `anthropic-workspace-id`.